**Q: My SSH session in Claude Desktop failed with a card about the sign-in helper not working, and the details say `its test run timed out`. Do I need to reinstall straight away?**

Not yet. On the card "Claude's SSH sign-in helper isn't working on this computer", these `What failed:` messages under **View details** share one procedure:

* `its test run failed`
* `its test run timed out`
* `its test run sent no answer`
* `its test run could not be started`
* `it failed while starting up` (Windows)

Try again first. If the card comes back, quit Claude Desktop and reopen it. Should neither step help, reinstall the app on macOS or Linux, or update it on Windows. Windows users shouldn't uninstall or reset the MSIX package, since doing so can delete data kept in it.